**Chapter excerpt: state, endurance and accounting in Managed Agents sessions**

Claude Managed Agents separates configuration from execution. An agent defines the model, prompt and tools, and an environment is a template for provisioning containers. The session is where they meet: one running instance of the agent inside the environment. Its `status` string takes exactly four values, `rescheduling`, `running`, `idle` and `terminated`.

Sessions are built to last through long interactions. Near the maximum context, the API compacts the conversation by condensing session history automatically. Because earlier tokens recur, built-in prompt caching stores them, making the work both faster and cheaper.

The session also keeps its own accounts in `usage`, a cumulative object. Token counts live there. So does `server_tool_use`, the place to learn how many web search and web fetch requests the session has issued. `list_cost` converts consumption into money at public list rates as an `{amount, currency}` pair.

The amount needs care when parsing. It is an integer written as a string and expressed in cents, so a `list_cost` amount of "340" means $3.40, not $340.

Spending and the limit on spending are separate fields. When a cap was set at creation, the session object includes a `budget` object describing it, also in cents: "500" caps the session at $5. With a `list_cost` of "340" against that budget, "160" cents remain. A session that reaches its cap pauses in the `idle` status, with the reason given in `stop_reason`. A later update can change the budget or remove it, and those are the only two budget operations an update supports.